**Q: Our test coverage is honestly pretty patchy, and some of the older modules have nothing at all. What happens when the Claude Security plugin for Claude Code suggests a patch for code that no test touches?**

The patch says so. Each fix goes through a review by agents independent of the one that wrote it, and that review looks at your project's tests against the change. When it marks the patched code as exercised by none of those tests, the patch notes that no project test of it was run. The patch's claim that the code's behaviour is otherwise unchanged then rests on review rather than on a test run.